**Editing an existing scheduled task**

*To change my Claude task from daily to weekly, I have to delete it and build a new one, don't I? I also want it to stop using tools without asking.*

You can make both changes on the existing task. Go to the **Scheduled** page (select **Scheduled** in the left sidebar or under **Explore**, or visit claude.ai/scheduled-task) and open the task. There you can edit its instructions, its cadence, meaning how often it runs, and its approval mode. The approval mode can be edited on the web and in Claude Desktop, provided your account has modes to choose from. Tasks that Claude creates start in Auto if your organization allows it, and those runs use tools without asking first, so switch yours to Manual.